A simulation-software firm has Claude Fable 5.2 refactoring solver code. The lead wants the best results and is tempted to turn everything to the highest setting.

On Claude Fable 5.2 and Claude Mythos 5.2, both meant for demanding reasoning and long-horizon agentic work, adaptive thinking is always on. That makes the effort parameter (`output_config.effort` in the Messages API) the main lever for thinking depth, latency and cost.

The starting point is `high`, the API default, which already delivers most of the capability gain. Improvements above it are uneven and task-dependent. `xhigh` is for the hardest long-running coding and agentic jobs, once a gain has been measured. `medium` or `low` fit where evals show quality holding.

`max` ignores token cost, running slower and pricier than `xhigh`, often for little benefit. The lead should keep it for measuring the model's ceiling or rare tasks where time and tokens don't matter.